The Claude SDK tool runner (beta), which runs tools and manages the conversation automatically, decides its next move by looking at its message history after your loop body returns. With the history untouched and tool calls present in the message, it appends the assistant message plus the tool results and continues. With the history untouched and no tool calls, the loop exits. If you changed the history, the runner skips its automatic append and works from your state unchanged.